**Organization and connection mode changes in Claude for M365**

An identity or organization change in Claude for M365 hides history. When a user's organization changes, for example by joining or leaving a team plan, earlier conversations stop appearing and remain on disk under the previous organization. When a deployment moves in either direction between a Claude account sign-in and a third-party platform, they remain on disk under the previous identity, with no path for the add-in to reach them. A move to the Enterprise Admin Console is handled differently. Changing connection mode deletes nothing in Excel, PowerPoint, or Word, but Outlook conversations can be deleted.